**File columns expected by tres-import-contacts**

The tres-import-contacts skill in the TRES Finance plugin for Claude Code expects three columns in a CSV or XLSX file:

- **Contact Name**: the label to assign to the address, required for import.
- **Contact Address**: the blockchain address, required.
- **Contact Tag**: optional; several tags can be comma-separated, as in `Exchange, Custodian`.

Headers are matched by name, case-insensitively, so the columns can appear in any order. Additional columns, such as the "Address details" enrichment columns produced by the export skill, are ignored.